Four kinds of agentic loop (turn-based, goal-based, time-based and proactive) make up the Claude Code team's guidance on handing repeated cycles of work to a coding agent. Readers who want the team's definition of a loop, along with advice on which type fits which situation, can find both in the June 30, 2026 article by Delba de Oliveira and Michael Segner, titled "Loop engineering: Getting started with loops."